**Advisor tool and zero data retention**

The advisor tool, the beta Claude API feature that lets an executor model consult a higher-intelligence advisor model mid-generation, is eligible for zero data retention (ZDR). Restrictions apply to Covered Models. The advisor model's output is returned in the API response, and nothing is stored server-side after the response.